The `enforcement_status[]` query parameter on `GET /v1/user_profiles`, the Claude API's beta List User Profiles endpoint, filters profiles by their enforcement status. A request that uses it fails with `overloaded_error` when a profile's enforcement actions cannot be read for the moment. This is distinct from `invalid_request_error`, which the same filter triggers under the `user-profiles-2026-09-04` and earlier beta headers.